**Worked example: tearing down a trial of the Claude Gateway Terraform deployment**

An engineer has run the Claude Gateway Terraform example for Cloud Run from anthropics/claude-code as a greenfield trial and wants to remove it. The example's guard rails make accidental deletion hard while keeping this kind of teardown easy, and they shape each step.

Cloud SQL and Cloud Run are covered by the `deletion_protection` variable, which defaults to `true`. The engineer changes it:

```hcl
deletion_protection = false
```

Editing the configuration is not enough. The provider checks the value in state, not config, so a destroy at this point would still refuse. The engineer applies first to record the change, and destroys afterwards:

```bash
terraform apply
terraform destroy
```

The destroy stops at the VPC network, and this is intended. The Private Services Access peering has `deletion_policy = ABANDON`, so Terraform never tears it down automatically; the peering is shared by every private-IP service on the VPC. Once the Cloud SQL instance is gone, the engineer deletes the peering by hand and destroys again:

```bash
gcloud services vpc-peerings delete --service=servicenetworking.googleapis.com \
  --network=cc-gateway-vpc --project=<project>
terraform destroy
```

Two other guard rails protect the rest of the project. The APIs remain enabled after the teardown because they are declared with `disable_on_destroy = false`. Other IAM bindings on the project and on secrets are never clobbered, because the example grants access through non-authoritative `_member` resources.